**Q: My understanding is that MCP's design principles are in priority order, so "convergence over choice" beats "pragmatism over purity" whenever they clash. Correct?**

That's mistaken. The Model Context Protocol (MCP) design principles have no fixed order of priority. When two of them conflict, they are weighed against each other, not ranked, so "convergence over choice" doesn't win automatically over "pragmatism over purity," and neither does any other principle over another.

For someone writing a Specification Enhancement Proposal (SEP), this means you can't settle a conflict by pointing to a principle's position in a list. If your proposal serves one principle while cutting against another, it should say which principle it cuts against and argue why.